**I assumed Cox's head of AI would say executive buy-in is the number one obstacle to AI adoption. Did he rank it first?**

No, he ranked it second. Asked about the biggest barrier to getting 15,000 people to adopt AI, Eric Pace, Head of AI at Cox Communications, said: "The first barrier to adoption is literacy, and the second is leadership support." Pace still treated leadership as necessary in that June 25, 2026 Q&A with Anthropic. In his view, adoption falls short unless leaders talk about AI, use it, and show publicly that it is there to amplify the work people do and not to take jobs. He added that without president Mark Greatrex visibly backing the effort, it would be very hard to sell the value proposition to the rest of Cox.